**Blocking `get_file_contents` on the local GitHub connector**

`get_file_contents`, a tool of the built-in GitHub connector in Claude Desktop on third-party inference, controls whether users can add repository files to projects, a feature of version 20.12914.0 or later. An admin turns the feature off by setting `get_file_contents` to `"blocked"` in the `toolPolicy` of the connector's `managedMcpServers` entry. The block has a second effect: it also keeps Claude from reading files in repositories.